The morning after a company announced its year-end results, a credit analyst goes looking for the regulatory filing and cannot find a quarterly report. The earnings-analysis skill in Anthropic's financial-services repository, part of the earnings-reviewer plugin, explains both likely reasons.

Its workflow directs Claude to SEC EDGAR at sec.gov/edgar/searchedgar/companysearch.html and to search by ticker symbol. For quarters 1-3, the document to use is the most recent 10-Q, the quarterly filing. For Q4, the document is the 10-K, the annual report, so a fourth-quarter update should use that instead. The workflow also notes that the filing may be made 1-5 days after the earnings release, which means it may not yet be on EDGAR the day after the announcement.